**I keep my plugin's config in my dotfiles and link it in. Now Claude Code says the manifest "was not read, because it resolves to" my dotfiles folder. How do I get my plugin loading again?**

When the `Plugin not loaded: its manifest ... was not read` message tells you where the manifest resolves, a symlink leads there. The link is either the `.claude-plugin` folder or the `plugin.json` file itself. Claude Code loads nothing from a marketplace plugin when it can't confirm that the manifest is inside the plugin or, for a local marketplace, inside that marketplace.

As the maintainer, find which of the two is the symlink and replace it with a copy of what it points to.